**My database stores box positions as fractions. How do I get those from Claude?**

Ask Claude for absolute pixel coordinates, then normalize in code. Claude's pixels refer to the image it processed after resizing, so divide x by the resized width and y by the resized height. Recover that size by passing your upload's width and height to this Python helper:

```python
import math


def count_image_tokens(width: int, height: int) -> int:
    return math.ceil(width / 28) * math.ceil(height / 28)


def resized_size(
    width: int,
    height: int,
    max_edge: int = 1568,
    max_tokens: int = 1568,
) -> tuple[int, int]:
    def fits(w: int, h: int) -> bool:
        return (
            math.ceil(w / 28) * 28 <= max_edge
            and math.ceil(h / 28) * 28 <= max_edge
            and count_image_tokens(w, h) <= max_tokens
        )

    if fits(width, height):
        return (width, height)
    if height > width:
        resized_h, resized_w = resized_size(height, width, max_edge, max_tokens)
        return (resized_w, resized_h)

    aspect_ratio = width / height
    lo, hi = 1, width
    while lo + 1 < hi:
        mid = (lo + hi) // 2
        if fits(mid, max(round(mid / aspect_ratio), 1)):
            lo = mid
        else:
            hi = mid
    return (lo, max(round(lo / aspect_ratio), 1))


resized_w, resized_h = resized_size(1920, 1080)  # (1456, 819)
x, y = 728, 409.5
print(x / resized_w, y / resized_h)  # 0.5 0.5
```

The defaults fit standard-resolution-tier models; high-resolution-tier models need `max_edge=2576` and `max_tokens=4784`. The results are relative coordinates in [0, 1].